`runner.PushMessages(...)` in C# and `runner.append_messages(message, tool_results)` in Python are the take-over calls of the Claude SDK tool runner (beta), used to send the assistant message and tool results from the loop yourself. Neither is a safe way to deny a tool call, because the tool function still executes afterward. Go offers no take-over: its `AppendMessages` does not take over the loop. In these three SDKs the approval gate belongs inside the tool function, which means `Run` in C# and the tool's handler in Go.